To find the transcript of a Claude Agent SDK session on disk, first check whether the `CLAUDE_CONFIG_DIR` variable is set. When it is, look in the `projects/` directory beneath the path it names. When it is not, the session transcripts are in their default location under the home directory, `~/.claude/projects/`.